**Covered Models in Claude Code (local mode) and Claude Cowork (local mode)**

Covered Models, the Anthropic models that require 30-day data retention, can be used under the Business Associate Agreement (BAA) in both Claude Code (local mode) and Claude Cowork (local mode). This holds on a HIPAA-ready Enterprise plan with the HIPAA configuration applied to those two products. Claude Code loses access to Covered Models while the organization has zero data retention (ZDR) for Claude Code, unless Anthropic has expressly authorized it for that organization.